**Claude Code in a terminal and Claude Desktop on 3P extensions**

Claude Code 2.1.359 or later, run in a terminal, also loads a user's skills and plugins from Claude Desktop on third-party (3P). Two conditions apply: Claude Desktop must be version 20.24353.0 or later, and Claude Code must use the same model provider and account. Claude Code can load the organization's remote managed MCP servers as well, unless the organization uses the Enterprise Admin Console. Administrators can keep all of these out of the terminal with keys in Claude Code managed settings.